An endpoint engineer at a logistics firm edits managed configuration by hand in JSON. To let dispatchers use their Outlook and SharePoint data with Claude, she duplicated the entry of another MCP server and changed a few values, but its old `url` line is still there and the entry is rejected.

The local Microsoft 365 connector is built into Claude Desktop on 3P, and its entry in `managedMcpServers` cannot mix `server` with `url`, `transport`, or `command`. She removes the leftover line and keeps the four required fields:

- `name`: a unique display name, shown to users in connector settings
- `server`: must be `microsoft365`
- `clientId`: the Application (client) ID of the Entra app registered for local mode
- `tenantId`: the Directory (tenant) ID

```json
{
  "name": "Microsoft 365",
  "server": "microsoft365",
  "tenantId": "DIRECTORY_TENANT_ID",
  "clientId": "APPLICATION_CLIENT_ID"
}
```